**A header log with no gaps on failed Claude calls (PHP)**

A dashboard that records `anthropic-ratelimit-requests-remaining` after Claude API calls misses data if it looks only at returned values, because a call that fails with an error throws instead of returning. With the PHP SDK, the success path makes the request through `->raw`, the accessor that returns the HTTP response, and takes the headers from there. The failure path works inside the `catch` block, where the headers are read from the exception's `$e->response`.